**Q: How does Claude Code's sec-default mod decide, at `tool.list`, that a tool belongs to the organization? Prefix match?**

For a managed MCP server it uses the whole name as the engine spells it, `mcp__<server>__`, never a fold (a comparison that lower-cases names and collapses runs of `-` and `_`). Another server whose name only begins like the organization's is therefore not taken for it.

Plugins the organization seats itself work differently. Such a plugin and its own servers, under the scope `mcp__plugin_<plugin>_`, are compared fold to fold, as the `tool.register` check compares them. So policy may list the plugin's id in another letter case, and another plugin whose name begins with the seated one's followed by `-` or `_` reads the same.